**Connectors in Claude Cowork**

A connector lets Claude work directly with one of the user's tools in Claude Cowork. Setup is per tool: the user adds a connector for each tool they want Claude to use. Permissions and access stay under the user's control. For a task such as SOX controls documentation, connecting tools is part of setup, since Claude is more powerful when it works directly with the user's systems.